# Questions and Answers on Checking a Populated Pitch Deck

These answers follow the pitch-deck skill, which guides Claude in filling PowerPoint templates and ships in the Pitch Agent plugin of Anthropic's financial-services GitHub repository.

**How can a fake table be spotted?**
If the columns were made by typing `|` characters or by spaces and tabs, the content is text and not a table. After creating any table, Claude must verify that it is an actual table object, and the skill's `xml-reference.md` file holds the methods.

**Why is white text on a yellow box a problem?**
It is inherited placeholder contrast: the data went in, but the placeholder's light-on-color scheme stayed, which makes the slide hard to read. Those colors are deliberately distinct to signal "replace me," whereas production slides typically set body content in dark text on light backgrounds.

**What fixes messy text?**
Text dumps are split into bullets (✓, ×, •), and one bullet style is defined and applied throughout. Boxes at the same hierarchy level get standardized fonts, and every text element is audited when contrast is poor.

**What stops content from overflowing?**
Explicit box widths do. Footnote boxes are 24cm wide on 4:3 slides and 32.5cm wide on 16:9 slides.

**What if the deck will not convert to PDF or images?**
Claude checks for LibreOffice, then tries an alternative command:

```
which soffice
libreoffice --headless --convert-to pdf presentation.pptx
```

The last resort is opening the file manually in PowerPoint or LibreOffice and exporting it.